Parallel agent execution and the business impact of remote agent adoption are grouped under a single heading, "economic unlock strategies", in a webinar about AI agents that run in the cloud. The heading is one of four learning topics, next to the supervisor experience, technical architecture insights and practical implementation guidance. Anthropic and Augment Code make this webinar, "Scaling development with remote agents", available on demand.